A data engineer runs a batch of chart questions through Claude with a magnifying tool attached. One long job ended without finishing, and its last message carried the stop reason `pause_turn`.

The Claude API can pause a very long turn server-side and signals it with `stop_reason == "pause_turn"`. When the Claude Cookbook zoom-tool notebook was published on November 22, 2025, the Anthropic Python SDK's beta tool runner (`client.beta.messages.tool_runner`, which executes tool calls in a loop) did not yet resume such turns itself. The caller needs a loop around the runner that replays the transcript and continues. The notebook captures the runner's messages, appends the paused assistant content, and starts a new runner with the result:

```python
final = runner.until_done()
if final.stop_reason == "pause_turn":
    snapshot = {}
    runner.set_messages_params(lambda params, _out=snapshot: (_out.update(params), params)[1])
    messages = [*snapshot["messages"], {"role": "assistant", "content": final.content}]
```

The rebuilt `messages` list is what he passes to the next `tool_runner` call.